Months after launch, a translation agency's weekly glossary-cleanup agent still has no spending limit. The developer's workaround is to watch costs by hand, and he wonders whether adding a limit means rebuilding the whole job.

It does not. The job is a scheduled deployment in Claude Managed Agents (beta), and a deployment's `budget` can be set through an update. In the Python SDK:

```python
updated_deployment = client.beta.deployments.update(
    deployment.id,
    budget={
        "type": "limit",
        "max_list_cost": {"amount": "2000", "currency": "USD"},
    },
)
print(updated_deployment.budget.max_list_cost.amount)  # 2000
```

The `amount` is a string and counts cents, so `"2000"` means $20; writing `"20"` would set a cap of twenty cents. Reading `updated_deployment.budget.max_list_cost.amount` confirms what was stored. The limit applies to each run individually, since it is copied onto every session the deployment starts, and it takes effect for runs started after the update.